**My new skill works when I try it in the chat where I built it. That proves it's working, right?**

Not yet, because in that chat Claude can see the conversation where you discussed the rules. To test the skill itself, meaning the folder of written instructions that Claude follows, start a new chat so that only the skill carries over. If memory is on, turn it off for that chat only, and do so before you send your first message. Then send a request that should trigger the skill. For a skill that makes every word of a dog description start with the letter A, send "Describe a dog." and check the reply.